**One repository, or all of them?**

Ngozi leads developer tooling at Acme. A colleague set up the build pipelines to sign in to Anthropic, and she wants to know whether the setup admitted one code repository or every repository the company owns.

She can read the `platform_federation_rule_created` activity in the Claude API's compliance activities feed (`GET /v1/compliance/activities`). It logs the creation of an OIDC federation rule, which lets an external identity provider's tokens authenticate. The optional `match_subject_prefix` field is the matcher for the token's `sub` (subject) claim:

- Despite the name, the match is exact unless the value ends with `*`.
- A trailing `*` makes it a prefix match, so "repo:acme/*" matches subjects that begin with "repo:acme/".
- An empty value matches any subject.

The optional `match_audience` is the token audience the rule matches, if one was set. Any additional matching on token claims or a condition expression is not included in the event.